**Q: Last time I tried, `claude agents` wouldn't take flags like `--model` or `--permission-mode`. Is that still the case?**

No, that changed in Claude Code v2.1.142. In that release `claude agents`, the command that opens agent view, began accepting nine flags:

- `--permission-mode`
- `--model`
- `--effort`
- `--dangerously-skip-permissions`
- `--settings`
- `--add-dir`
- `--plugin-dir`
- `--mcp-config`
- `--strict-mcp-config`

Agent view is the research-preview screen where you dispatch and watch Claude Code background sessions. Other flags came in their own releases: `--cwd` in v2.1.141, `--allow-dangerously-skip-permissions` in v2.1.143, and `--agent` in v2.1.157. When a flag from the list above isn't accepted, check that you're on v2.1.142 or later.